**Q: We have investment analysts who hate fiddling with prompts. Am I right that Hebbia users can skip learning prompt engineering?**

That matches what Hebbia says. Raymond Verbeke, Strategy Lead at Hebbia, stated in the company's Claude customer case study: "Investment analysts who leverage Hebbia love that they no longer need to become prompt engineers thanks to Hebbia's ability to translate natural language into the most performant prompts." By his account, an analyst writes a request in ordinary language and Hebbia converts it into a high-performing prompt. The claim about analysts' reaction comes from Verbeke, speaking for Hebbia.